Two hours became the limit for answering a permission request in one kind of work, where earlier versions had waited as long as the person took. Past the limit the request was declined, and Claude completed the rest while skipping that step and any later ones requiring approval. Claude Desktop v18.57950.1 (2026-12-08) introduced this for third-party (3P) deployments, and it applied to scheduled Cowork tasks.